# Migration memo: older Claude models in our services and agents

**To:** platform engineering
**Subject:** three model changes on the Claude API and in Claude Managed Agents

An inventory should search every repository and agent configuration for the identifiers below. The dates are those of the Claude API, and other platforms need their own check.

| Search for | Status | Action |
|---|---|---|
| `claude-sonnet-4-5-20250929`, `claude-sonnet-4-5` | Retired November 30, 2026 | Upgrade to Claude Sonnet 5.5 |
| `claude-opus-4-5-20251101`, `claude-opus-4-5` | Deprecated November 23, 2026; retirement scheduled for January 22, 2027 | Migrate to Claude Opus 5.5 |
| `claude-opus-4-8` with `speed: "fast"` | Fast mode removed November 30, 2026 | Remove `speed`, or move to Claude Opus 5.5 |

**First priority: Claude Sonnet 4.5.** Every Claude API request to this model returns an error, so any remaining caller is already broken.

**Equal priority: agents on Claude Opus 4.8 with fast mode.** In Claude Managed Agents, each agent that sets `speed: "fast"` on this model must be updated. An owner who wishes to keep the agent on Claude Opus 4.8 sends a `model` object that omits `speed` and repeats the settings worth preserving. Anthropic stores the result as a new agent version, and adopting that version calls for the same changes as a model retirement. Owners should count the task as finished only after both the update and those changes are done.

**Scheduled work: Claude Opus 4.5.** The deprecation announcement sets a deadline. All Claude API callers should be on Claude Opus 5.5 ahead of January 22, 2027.